How long should a setup screen wait before calling something broken? A developer at an event-ticketing company set a ten-second limit, and a venue operator saw an error soon after Anthropic approved it, because some items hadn't switched on yet.

The company offers Enterprise Frontier Safeguards (EFS) through Claude Platform and had marked this venue for it. For a customer the platform marked, all four features in the user profile's `programs.efs.features` usually become `active` within seconds of approval, though it can take a few minutes. The four are `data_retention_exemption`, `cmek`, `storage`, and `human_review_exemption`.

Ten seconds covers less than that range. The screen should allow for a few minutes, show a waiting state in the meantime, and retrieve the profile again with `GET /v1/user_profiles/{id}` until each feature's `status` reads `active`. A list call won't work for this, as it returns `programs.efs` as `null`.